**Sign in to Amplitude as Claude** is the Claude Tag route that connects the Amplitude connector by signing in as an Amplitude user. The admin who sets it up should sign in as a dedicated user created for the connector, for example `claude@yourcompany.example.com`, and not with their own account. Anyone in a channel where the connector is on can ask Claude to use it. As a result, every member of those channels gets access, through Claude, to everything the signed-in user can reach in Amplitude.